**Q: Do I need a separate code path for creating sessions with memory stores, one for cloud and one for self-hosted Managed Agents environments?**

One code path covers both. In Claude Managed Agents, a session on a self-hosted environment (tools run in your container) declares its memory stores in `resources` at session create, with the same entry shape a cloud session uses. In Python:

```python
resources=[
    {"type": "memory_store", "memory_store_id": store_id, "access": "read_only"},
]
```

A session can attach at most 8 stores. What changes is on the worker side: a self-hosted session needs a Python, TypeScript or Go SDK worker to download and sync the stores. The feature is unavailable on Claude Platform on AWS and on Claude Models on Google Cloud (Anthropic managed).